**Letting the API choose which block to cache**

Developers who want prompt caching with the least setup can have the Claude API cache the last cacheable block on its own. Caching makes repeated context cheaper after a first, full-price request. The switch sits at the top level of the Python call, at the same depth as `model` and `system`, and its name is `cache_control`, with the value `{"type": "ephemeral"}`. This mode is called automatic caching.

```python
handbook_answer = client.messages.create(
    model="claude-opus-5-6",
    max_tokens=16000,
    system=handbook_text,
    messages=[{"role": "user", "content": "List the onboarding steps"}],
    cache_control={"type": "ephemeral"},
)
```